During peak times, a Claude API application can receive "server overloaded" errors. Requests that the API handles before all others are less exposed to these errors, and that preferential handling is what Priority Tier provides. The tier belongs to the legacy service tiers feature and works only for organizations already holding a capacity commitment. Since commitments can no longer be bought, a team without one that needs guaranteed capacity should contact Anthropic sales.